# One call, three functions: what your code receives when Claude uses a tool

Imagine Claude calls `calculate_sum` with `a` set to 15 and `b` set to 27. The beta tool runner in the Claude SDKs invokes your function automatically, but the function's shape depends on the language.

**C# looks values up.** In Anthropic's example pattern, the `Run` delegate of a `BetaRunnableTool` has no typed input. Each argument is fetched from `toolUse.Input` by key, with `.GetDouble()` here or `.GetString()` for text:

```csharp
Run = (toolUse, _) =>
{
    var a = toolUse.Input["a"].GetDouble();
    var b = toolUse.Input["b"].GetDouble();
    return Task.FromResult<BetaToolResultBlockParamContent>($"{a + b}");
},
```

**Go gets a struct.** The handler is the third argument of `toolrunner.NewBetaToolFromJSONSchema`, after the name and the description. Its parameters are a `context.Context` and your input struct, which the SDK also reflects on to build the schema:

```go
calculateSum, err := toolrunner.NewBetaToolFromJSONSchema(
	"calculate_sum",
	"Add two numbers together.",
	func(ctx context.Context, input CalculateSumInput) (anthropic.BetaToolResultBlockParamContentUnion, error) {
		return anthropic.BetaToolResultBlockParamContentUnion{
			OfText: &anthropic.BetaTextBlockParam{Text: fmt.Sprintf("%d", input.A+input.B)},
		}, nil
	},
)
```

`CalculateSumInput` holds two `int` fields, `A` and `B`. Two separate errors are involved: the handler returns one beside its content union, and the constructor returns one beside the tool.

**Java gets an object.** A `BetaRunnableTool` pairs an input class with a lambda, which receives a parsed instance of that class. The lambda may also use objects your application already owns, such as a `WeatherService`:

```java
BetaRunnableTool calculateSum = BetaRunnableTool.of(
    CalculateSum.class,
    input -> BetaToolResultBlockParam.Content.ofString(
        String.valueOf(input.a + input.b)));
```

`CalculateSum` declares public `double` fields `a` and `b`. The lambda returns a `BetaToolResultBlockParam.Content`, and `ofString()` wraps text into that type.

All three functions encode the sum as a string before returning it.